Priya runs a nightly shell script that asks Claude to check her team's web app. Claude seems to have finished answering, yet the process stays alive, and she suspects a hang.

Her script uses `claude -p`, the non-interactive mode of Claude Code, and staying open can be normal there. Once Claude has finished its turn and stdin has closed, the run can remain open to wait for background work that Claude started. That work includes background commands, background subagents and workflows, Monitor watches, and pending `/loop` wakeups.

The wait is usually bounded. By default Claude Code stops background work 10 minutes after Claude's most recent turn. A background command from the main conversation that is still running, or a pending self-paced `/loop` wakeup, can carry the run past that point. Priya should let the process exit by itself.